**What Claude's sensitivity label blocking compares**

Claude Enterprise organizations can use a beta feature that stops Claude from working with content bearing selected Microsoft Purview sensitivity labels, both in the Microsoft 365 connector and in Claude for Excel, PowerPoint, Word, and Outlook. The mechanism is a comparison. On one side is the organization's list of blocked labels. On the other is the label that Microsoft reports for an item, or the label stored in the document or email attachment.

Several limits follow from that design. An item with no label, or with the wrong one, may not be blocked. The same holds for an item whose label Microsoft hasn't recorded yet. Microsoft registers new labels on its own schedule, including those applied by auto-labeling policies and library defaults, and Claude can read the content until registration happens.

Search depends on Microsoft's search index. Before the index holds the label, a search can return the name of a blocked file, or the subject, sender, recipients, and date of a blocked email. Labeled messages in Sent Items and Drafts might still appear when Claude searches the whole mailbox.

Because the list drives the comparison, a label that encrypts content has to be added like any other if you want it blocked. Encryption alone shouldn't be relied on to keep the content from Claude.

Other Microsoft policies play no part in the check. Label blocking doesn't evaluate Purview data loss prevention policies or policies set for Microsoft Copilot. It also leaves people's Microsoft 365 access as it was, so they can still open the content there.